Dana builds a lookup assistant for a spare-parts warehouse. Her meaning-based search returns roughly related items, yet a clerk who types an exact part code or supplier name wants that precise record. Embeddings blur such strings.

Full-text search is the pattern that catches exact names, IDs and codes. The Claude Cookbook's MongoDB Atlas example for Claude Managed Agents implements it with the `$search` stage (BM25), which does keyword and phrase matching over text fields. The Python builder below returns plain aggregation stages. `LEXICAL_PATHS` holds the searchable fields, which Dana would set for her own collection, and `_project_stage()` selects the returned fields.

```python
def build_lexical_pipeline(query, *, limit, search_index=SEARCH_INDEX_NAME) -> list[dict]:
    return [
        {"$search": {"index": search_index, "text": {"query": query, "path": LEXICAL_PATHS}}},
        {"$limit": limit},
        _project_stage(),
    ]

hits = list(
    coll.aggregate(
        build_lexical_pipeline("cash deposit just under the reporting threshold", limit=3)
    )
)
```